`copyFullResponse` can be switched on from inside Claude Code. The `/copy` command shows a picker when a response contains code blocks or blockquotes, and selecting **Always copy full response** there sets the key to `true`. In `/config`, the same key goes by the label **Skip the /copy picker**. Once it is `true`, `/copy` copies the full response without showing the picker.